**Q: I pay for Claude Pro once a year and like getting it over with. I assume I can pick yearly billing for Ultra too. Where's the option?**

There isn't one at the moment. The Claude Ultra plan is currently available as a monthly subscription only, so annual billing can't be selected for it the way it can for your Pro plan. On the web, Ultra costs $200 per month; mobile pricing may vary by app platform. If you move from an annual Pro plan to Ultra, you switch from yearly to monthly billing. A remaining annual Pro balance greater than the Ultra price comes back as an account credit toward future subscription costs, provided the billing address stays the same.